Vault storage does not shield a key from cleanup in Claude Managed Agents (beta). When you clear Claude keys out of a `limited` cloud sandbox, a key saved as a vault credential is removed like one found in a file, repository, agent prompt, or deployment. This holds for keys from the session's organization (the one that runs the session) and for keys from trusted organizations (others whose credentials you allow in your sandboxes). Move each key's remaining Claude API calls out of the sandbox as part of the same job.